**Writing a response type for `POST /v1/messages` on the Claude API. Should `diagnostics` be optional or nullable?**

Nullable. On September 23, 2026, responses from `POST /v1/messages` began always including `diagnostics`, the field used by cache diagnostics. When the request didn't include the `diagnostics` object, the response carries:

```json
"diagnostics": null
```

Test the value, since the key's presence doesn't tell you whether the request opted in. The change came in two steps. On September 18, 2026, it applied to requests that sent the `cache-diagnosis-2026-04-07` beta header; before then, those responses omitted the field when the request had no `diagnostics` object. Five days later it covered all responses from the endpoint. Saved responses from before those dates may lack the key.